**Q: With `OTEL_LOG_RAW_API_BODIES=1` in Claude Code, some of my logged responses look cut off, and the model's thinking is missing. Is my collector dropping data?**

Both effects are what Claude Code does by design. Setting the variable to `1` selects inline mode, where the `claude_code.api_response_body` OpenTelemetry event carries the response in its `body` attribute. That value is the JSON-serialized Messages API response, including the id, content blocks, usage and stop reason. It is truncated at the content limit, which is 60 KB by default, and extended-thinking content is redacted.

To tell which events were cut, check `body_truncated`. It equals `"true"` when inline truncation happened. The attribute is absent when nothing was truncated, and it is also absent in file mode (`OTEL_LOG_RAW_API_BODIES=file:<dir>`).